**Ever since we started showing the model its remaining token count after each tool call, Claude Sonnet 5.5 doubts our users' messages. Coincidence?**

Probably not. A countdown that your harness adds after tool results places text right after those results, potentially on every tool call. Claude Sonnet 5.5 is trained to resist prompt injection through tool results, and this pattern can lead it to treat a real user message as injected. In interactive sessions where users can type mid-turn, leave out your own token or budget countdown.

Task budgets, which are in beta, add a similar countdown and haven't been seen to cause this misread. Should it appear while a task budget is set, try running the session without one.